A technical writer named Tomás has been asked to package his company's style rules so that Claude can apply them through a Claude Code plugin. He has an empty editor open and wonders whether to begin by creating folders. The implementation workflow in plugin-dev's skill-development skill (anthropics/claude-plugins-official) puts two steps ahead of any file creation.

Step one, "Understand use cases", asks him to identify concrete examples of how the skill will be used. Step two, "Plan resources", has him determine which scripts, references and examples the skill needs. Scripts are executable code, references are documentation loaded into context as needed, and examples hold working code. Only at step three does he create the directory structure. For Tomás, that means first listing real requests, such as a colleague asking to check a draft against the rules, and then deciding which supporting files those requests call for.